An administrator comparing a report from the Admin API with claude.ai may see two different names for the same Claude Enterprise custom role. That can happen with a role Anthropic provisioned: the API's name can differ from the on-screen label, and Anthropic might rename the role later. A configuration file that matches roles by name could therefore stop matching. Save the `id` (for example `rbac_role_01CdEfGhIjKlMnOpQrStUv`) as the durable reference, and treat `display_name` as the place to read the name.